A backend engineer named Tomás has been through the guided demo in Anthropic's agent-sdk-workshop repository, and he feels boxed in. All he could do there was turn three switches on or off. He wants to decide which kinds of tools the agent gets, which helpers it has, and what its instructions say.

That control comes with the workshop's breakouts. In the guided demo, the agent is configured by flipping three booleans. In the breakouts, three different things are in his hands: he picks tool categories, he picks sub-agents, and he edits the system prompt directly. In the `00-warmup` breakout these appear as `TOOL_CATEGORIES`, `SUBAGENTS` and `SYSTEM_PROMPT`.

Tomás can try this style on the company-briefing agent he already knows by running `./workshop breakout 00-warmup`, changing one of those three settings, and running the command again.